**User-typed commands under strict sandbox mode**

A Claude Code user who has turned off Claude's unsandboxed retries might expect every command in the session to be sandboxed. Commands that the user types personally are an exception: in most sessions they run outside the sandbox, whether `sandbox.allowUnsandboxedCommands` is set to `false` or left at `true`. The place where a user enters such commands is the `!` shell-mode prompt.